An MCP (Model Context Protocol) server is the recommended connection when the people who need a system work in Claude Code and the system has no command line tool (CLI). Either kind of server fits this case. A local MCP server runs on one person's computer, and a remote MCP server is hosted on the internet; Claude Code can use both.